**Will `{"role": role, "content": text}` crash in production on Python SDK v2?**

CI's type check went red on our history loader after upgrading the Anthropic Python SDK. Is this urgent?

**Answer:** It affects type checking only. In v2, `MessageParam` is a union with one type per role, and a dict whose `role` is a variable that can hold more than one role matches none of them. To satisfy the checker, branch on the role and build the dict for one role at a time:

```python
def to_message(role: Literal["user", "assistant"], text: str) -> MessageParam:
    if role == "user":
        return {"role": "user", "content": text}
    return {"role": "assistant", "content": text}
```

Each return statement now names a single role, so it matches one type in the union.